**Compaction or pruning for computer use history: is there one right answer?**

*A teammate says to always drop old screenshots, another says to always compact. Both sound very sure.*

Each of them is right for a different set of models. With Claude's computer use tool, the method for shortening a long screenshot history follows from whether your model has preserved thinking.

- **Models with preserved thinking:** use on-demand compaction, which is a beta feature. Stay away from pruning (removing older screenshots), because taking a screenshot out invalidates the thinking that came after it.
- **All other models:** pruning older screenshots is the recommended approach.

Whichever applies, do it before the conversation reaches the Claude API's limits on image count and request size. If you must prune on a model with preserved thinking, you also have to drop the thinking blocks that pruning invalidated.